Guarding an MCP tunnel's proxy against server-side request forgery (SSRF) starts with a tight list of IP ranges. An operator works out the narrowest CIDR ranges that include all of the deployment's MCP servers and configures only those. In MCP tunnels, a Claude Platform research preview, the setting that holds them is `upstream.allowed_ips`, the main SSRF protection the proxy has.